A regulatory affairs specialist at a device company has a draft study protocol that covers the background, objectives, design and intervention, but it stops there. She still needs the parts on how outcomes are measured, how adverse events are reported and how the data are analyzed.

Step 4 of the clinical-trial-protocol skill covers those parts. The skill, a Claude Code skill in Anthropic's anthropics/healthcare GitHub repository, calls this step "Clinical Protocol Operations and Statistics" and defines it in `references/04-protocol-operations.md`. It generates Sections 8-11, the operational, assessment and statistical sections. They add efficacy and safety assessments, adverse event reporting, a statistical analysis plan with sample size calculation, regulatory and operational considerations, and references, which complete the protocol. The skill's README warns that the result is a preliminary protocol and does not constitute FDA or IRB determination or approval.